**Q: I put my API key's ID in `actor_ids[]` to get everything spent through that key, but the total looks low. Isn't the key the actor?**

Not always. On the Claude API's beta endpoint `GET /v1/organizations/analytics/cost`, `actor_ids[]` filters by the identity that usage is attributed to, given as a tagged ID: `user_...`, `svac_...` for a service account, or `apikey_...`. An `apikey_` entry matches only usage attributed to the key itself. Usage on that key that is attributed to a user or a service account is not matched, which can explain your low total.

To match every request the key authenticated, use `api_key_ids[]` instead:

```
GET /v1/organizations/analytics/cost?starting_at=2026-03-01T00:00:00Z&api_key_ids[]=apikey_...
```